# Docker Compose or Kubernetes: what changes in the PostgreSQL setup of self-hosted Claude Managed Agents

Both install methods of self-hosted Claude Managed Agents configure the same server. This comparison covers servers with `store.backend: postgres`.

| Topic | Docker Compose | Kubernetes |
| --- | --- | --- |
| Settings file | `compose.config.yaml` | The `server.config` value of the server Helm chart |
| Servers' database role, when a different role runs `migrate` | `store.migrate_grant_to` (`CMA_STORE__MIGRATE_GRANT_TO`) | The chart's `migrate.grantTo` |
| Credential encryption key | Set by the install | Set by the install |

Naming the servers' role, by either route, causes each migration to grant that role the privileges it needs.

**Same on both: keys stay out of the file.** `CMA_STORE__CREDENTIALS_ENCRYPTION_KEY` holds 32 random bytes in base64 and encrypts stored credentials. `CMA_STORE__CREDENTIALS_ENCRYPTION_KEYS_RETIRING` holds older keys that remain usable for decryption while you rotate, and it depends on the current key being set. Writing either one into the settings file stops the server from starting.

**Same on both: one string covers four jobs until you split it.** `store.database_url` is required. Upkeep connections such as the heartbeat use `store.control_database_url`, the notification listener uses `store.listen_database_url`, and the `migrate` command uses `store.migrate_database_url`. Any of the three that you leave unset falls back to `store.database_url`.

**Same on both: transaction-mode poolers.** A connection pooler in transaction mode can carry neither the listener's connection nor the one for `migrate`. When `store.database_url` names such a pooler, the fallback sends both through it, so give `store.listen_database_url` (`CMA_STORE__LISTEN_DATABASE_URL`) and `store.migrate_database_url` (`CMA_STORE__MIGRATE_DATABASE_URL`) strings that go around the pooler.